Billing for dreams in Claude Managed Agents follows standard API token rates, and the rate that applies belongs to the model selected for the dream. A dream is an asynchronous job, in research preview, that reads a memory store and past session transcripts and writes a reorganized memory store. Its exact totals appear in the resource's `usage` field, which C# and Go spell `Usage`. This Python SDK snippet fetches a dream and reads one of those totals:

```python
dream = client.beta.dreams.retrieve(dream.id)
print(f"status={dream.status} input_tokens={dream.usage.input_tokens}")
```